**Q: I just set up the product-legal plugin from Anthropic's claude-for-legal repo. When I run a feature risk assessment, where does the header at the top come from, and where does the file get saved?**

Both come from your plugin configuration file, `~/.claude/plugins/config/claude-for-legal/product-legal/CLAUDE.md`. The feature-risk-assessment skill tells Claude to prepend the work-product header found under `## Outputs` in that file. The header is not the same for everyone: it differs by user role, which is set under `## Who's using this`.

For the save location, the skill points Claude to the Launch review process part of the same file and tells it to put the assessment wherever that part says review docs go.